A tenant administrator who oversees several bureaus is issuing keys for different monitoring tools and wonders whether each one uses up part of a bureau's allowance. In Claude for Government it does not. Keys created in the tenant admin portal have their own limit of 50 active keys, separate from each organization's limit.

The count of 50 applies whatever the keys read. A tenant key with **Compliance activity feed** selected, which is the kind used for the Compliance API's audit events, counts toward the same total as any other key made in that portal. Compliance API keys never expire, so an administrator approaching the limit should review the active ones. Each key is rotated and revoked on the page where it was created.